**Q: Code review flagged that our Go agent definition has an MCP URL but no bearer header. Did the author forget something? This is Claude Managed Agents.**

Nothing is missing. Claude Managed Agents divides an MCP (Model Context Protocol) connection between two objects. The agent only declares that the server exists, giving it a name and a URL, and it carries no authentication. The secrets live in a vault, an object that stores credentials, and the session attaches that vault when it is created.

In the Go SDK, the declaration goes in `MCPServers` on `client.Beta.Agents.New`, while the vault is passed as `VaultIDs` on `client.Beta.Sessions.New`. If your reviewer wants to find the token, the place to check is the vault and the session creation code. Putting auth in the agent definition would be the mistake.